A translation agency with a Claude Console organization loads Claude cost data into a warehouse. Its loader maps a `null` workspace to "Default" and expects only two service tiers. Those rules came from the legacy Usage and Cost API.

The Usage and Cost Analytics API (in beta) uses different values:

| Case | Legacy | Analytics API |
| --- | --- | --- |
| Default workspace | `workspace_id: null` | Its real `workspace_id` |
| Usage with no inference geo | `"not_available"` | `null` |
| Usage with no service tier | `"standard"` | `null` |
| Cost `service_tier` | `standard` or `batch` | The actual tier |
| `amount` | `"123.45"` | `"123.450000"` |

Cost rows also add `list_amount`, the cost at list prices. As a filter, `inference_geos[]=not_available` still matches rows with no inference geo. The loader needs the default workspace's real ID, nullable geo and tier columns, and six-decimal amounts.